**Briefing: questions about Zero Trust and agentic attackers**

*Who first formalized Zero Trust?*
Anthropic's guide on Zero Trust for AI agents credits Stephen Paul Marsh, who first formalized the concept in a doctoral thesis at the University of Stirling in 1994.

*Which published frameworks codify it?*
The guide points to two. SP 800-207 Zero Trust Architecture came from NIST in 2020. The Zero Trust Implementation Guides (ZIGs) followed from the National Security Agency (NSA) in 2026. Taken together, the guide says, these frameworks codify principles that redefine how organizations approach security.

*What is different about agentic attackers?*
In the guide's words, "Agentic attackers have unlimited patience and near-zero per-attempt cost." An adversary of that kind can grind through tedious steps at scale.

*Which mitigations lose value against such an adversary?*
Those whose value comes from friction rather than a hard barrier degrade significantly, the guide says. Its examples are SMS-based MFA (multi-factor authentication), non-standard ports, rate limits and extra pivot hops.

*Which controls hold up?*
The guide evaluates controls with a design test called "impossible, not tedious," which asks whether a control makes an attack impossible or merely tedious. It finds a shared pattern among the controls that survive: cryptographic identity, expiring tokens, hardware-bound credentials, and network paths that do not exist rather than paths that are only inconvenient.